**ZDR status of `bash_20250124`**

`bash_20250124`, the Claude API bash tool through which Claude requests shell commands, is listed as eligible for zero data retention (ZDR). The eligibility is not unconditional, because restrictions apply to Covered Models. The bash tool is a client-side tool, so the commands that Claude requests are executed in the developer's own environment rather than by Claude.